The operations lead at a ski-rental booking service wants a Claude account login live for the winter rush and then left untouched until spring. She asks the developer whether it can be built once and forgotten.

That plan conflicts with the status of Claude Platform OAuth, the feature behind signing in with Claude and Linked billing. It is a Beta Service, meaning prerelease software, and it might not be suitable for production use. Its endpoints, parameters and behavior can change while the beta lasts, so the developer should expect to revisit the integration during the season.

She also asks which terms apply. Claude Platform OAuth is provided under the company's agreement with Anthropic, such as the Commercial Terms of Service (https://www.anthropic.com/legal/commercial-terms), together with the Service Specific Terms (https://www.anthropic.com/legal/service-specific-terms).